**Model inference through an organization's configured provider**

When an organization configures a provider and has Claude Desktop route model inference through it, the organization is running what Anthropic calls Claude Desktop on third-party (3P). The term appears in Anthropic's changelog for Sep 10, 2026, where organizations with this setup were told that session retention, the automatic and permanent deletion of idle sessions from people's devices, was available to them.